**Short names in unattended runs**

Sergei builds automation that runs Claude Code in non-interactive sessions, with nobody typing at the terminal. His team's plugin, `my-plugin`, includes skills named `feedback` and `login`, and he would like his scripts to call both without the plugin prefix.

A plugin skill's full command carries the prefix, as in `/my-plugin:feedback`. The bare form also works unless another command already uses that name. In non-interactive sessions, the names `help` and `feedback` aren't reserved for their terminal-only built-in commands, so a plugin skill with either name keeps its bare command, and `/feedback` reaches Sergei's skill.

`login` is treated differently. Every other terminal-only built-in's name, such as `/login`, stays reserved even though the built-in can't run in those sessions. His scripts call that skill as `/my-plugin:login`.